Agent Proxy carries the network requests that Claude makes while working in Claude Tag, for example a `curl` command run in a support channel. As Claude Tag's network layer, it applies domain entries, which are rules in a Claude Tag Bundle that name hosts. When an allow entry matches a request, Agent Proxy passes it on. When a block entry matches, Agent Proxy refuses it. Claude Enterprise organizations can manage these entries through the Claude Tag API, which is in beta.